**Is there an API call that shows every telemetry destination my org has set up?**

Yes. The Claude API has a List Telemetry Destinations endpoint, `GET /v1/organizations/telemetry_destinations`, which is one of the beta organization endpoints. It returns your organization's telemetry destinations ordered newest first, so the most recent ones appear at the top of the first page.

Called with no query parameters, it isn't restricted to any workspace. If you only care about particular workspaces, the optional `workspace_ids[]` parameter narrows the result to destinations that cover at least one of them. Results are paginated, 20 per page by default.

```bash
curl https://api.anthropic.com/v1/organizations/telemetry_destinations \
    -H 'anthropic-version: 2026-10-21' \
    -H "Authorization: Bearer $ANTHROPIC_API_KEY"
```